**Onboarding note: viewing the results of our Claude app eval**

Welcome to the team. Our repo holds an eval for our Claude-powered app, built with `/claude-api build-eval`. We keep it in version control because an eval has value only when someone can rerun it. We expect to do that on the next model, on next quarter's traffic and after each prompt rewrite.

The results are read in `report.html`, which a builder script generates. The lite builder, `shared/evals/report/build-report-lite.mjs`, belongs to the claude-api skill, so by default you will not find it in an application repo like ours.

To generate the report on your machine:

1. Run any `/claude-api` command. This extracts the lite builder together with the skill's guides.
2. Note the "Base directory for this skill" shown when the skill loads.
3. Run the builder with `node` on the flow's directory, where `<flow>` is the name of the flow under evaluation:

```bash
R="<base directory>/shared/evals/report"
B="$R/build-report.mjs"; [ -f "$B" ] || B="$R/build-report-lite.mjs"
node "$B" .claude/hillclimb/<flow>/
```

The second line selects the full viewer's builder, `build-report.mjs`, when that file exists and otherwise falls back to the lite one.

If we ever want the eval to stand fully on its own, we can copy `build-report-lite.mjs` into the committed eval directory. It weighs 15 KB and has no dependencies. The full viewer's files, `build-report.mjs` and `lib/`, come to about 1 MB, and copying them is an option only when they are present on disk.